Which model handles work that one Claude Code subagent passes to another? By default, a subagent you defined uses the model of the subagent that spawned it. Where the definition lives doesn't change with depth either, since the scopes used for top-level subagents serve the lower layers too. These two rules describe nested subagents, the subagents that run beneath another subagent.